**What's the right exit condition for a Managed Agents event loop in TypeScript?**

Two conditions end the loop in Claude Managed Agents: a `session.status_terminated` event, or a `session.status_idle` event whose `stop_reason.type` is something other than `requires_action`. With the TypeScript SDK's beta sessions API, where `handle` is your own event handler:

```ts
const stream = await client.beta.sessions.events.stream(session.id)

for await (const event of stream) {
  handle(event)
  if (event.type === 'session.status_terminated') break
  if (event.type === 'session.status_idle') {
    if (event.stop_reason.type === 'requires_action') continue
    break
  }
}
```

The `continue` branch covers the case where the agent is waiting for your client to send something, such as a tool confirmation. The final `break` covers `end_turn`, `retries_exhausted` and `budget_reached`.